**I come from stateless request/response APIs, so I figured nothing sticks around once my Managed Agents run finishes. Right?**

No, that model doesn't fit here. A session in Claude Managed Agents (beta) is a stateful resource, and its transcript persists until you delete it. Finishing the work does not remove the transcript, so if you want it gone, your application has to delete it.

The retention status matches this design. Managed Agents is not eligible for zero data retention (ZDR). The one exception is self-hosted Managed Agents under Legacy ZDR. For any other setup, plan on transcripts remaining stored until you remove them yourself.